`VaultIDs: []string{vault.ID}` is the line that gives a Claude Managed Agents session access to MCP credentials in Go. It goes in `anthropic.BetaSessionNewParams`, the beta parameters passed to `client.Beta.Sessions.New`. A vault contains credentials for the MCP server URLs that the agent declares. Since the value is a slice of strings, one ID is not a limit, and a session can attach several vaults.

```go
session, err := client.Beta.Sessions.New(ctx, anthropic.BetaSessionNewParams{
    Agent:         anthropic.BetaSessionNewParamsAgentUnion{OfString: anthropic.String(agent.ID)},
    EnvironmentID: environment.ID,
    VaultIDs:      []string{vault.ID},
})
if err != nil {
    panic(err)
}
```